The Cafeteria connector for Claude, which queries Cafeteria's research on young consumers, can run ClickHouse SQL against documented Cafeteria tables. This option is meant for slices of the data that the connector's other tools don't cover. The SQL is read-only, and results are capped at 1,000 rows. As with every query through the connector, it is scoped server-side to the tables the user's organization is licensed for.